Sorting one Claude API response into reasoning, requested tool calls and reply text takes a loop, because thinking with tools can return all three in the same `content` array. Position is unreliable: under adaptive thinking, Claude Opus 5.6 can skip thinking and return no `thinking` block. With the Anthropic Python SDK, the code iterates over `response.content` and dispatches with `match block.type:`.

```python
thoughts, calls, replies = [], [], []

for block in response.content:  # response: a thinking-plus-tools message
    match block.type:
        case "text":
            replies.append(block.text)
        case "tool_use":
            calls.append((block.name, block.input))
        case "thinking":
            thoughts.append(block.thinking)
```